The address and the credential that a self-hosted Claude Managed Agents server uses for its model gateway are where diagnosis begins if every turn fails. After checking those two, read the gateway's own log. An entry showing that the gateway refuses part of the request means the gateway has to be brought in line with the model gateway requirements for self-hosted Claude Managed Agents.